The configuration guidance for Anthropic's Customer Support plugin, part of the knowledge-work-plugins GitHub repository, names four additional data sources that users can connect. In the order given, they are a support platform, a knowledge base, a project tracker and a CRM. Users add them through their Claude settings. The guidance presents these connections as the route to the richest experience, while noting that the plugin works out of the box with its included MCP connections.